Linked organizations are the claude.ai and Claude Console organizations that sit under one Claude Enterprise parent organization, and a parent can have many of them. Three things are common to all: identity, SSO, and SCIM. Four things stay separate in each linked organization: billing, members, projects, and API keys. A customer might, for example, link one organization for production and another for staging.